Slow work, in an async tool loop on the Claude Messages API, is the part of a tool call that runs in the background after the call gets its first, running result. It comes with two requirements when real tools replace the stand-ins in Anthropic's Python tutorial. The work needs a time limit, so that every call ends. The cleanup code that runs when the loop stops must also remain able to stop it, and that includes any child processes.